# Questions about shop-floor history in `quote-build`

The `quote-build` skill in Anthropic's Claude for Manufacturing plugin ranks sources of machine hours on a four-rung ladder: routing, closed-job actuals, geometry-derived, first principles. These answers explain when recorded history counts.

**What makes actuals rung 2?**
They must be setup and run hours from closed production work orders for the same part and operation, carrying `actuals_confidence: recorded`. The sheet names every work order.

**Why would actuals rank lower than a geometry estimate?**
The backflush check flags some as `probable_standard`, meaning they may simply be the routing standard posted against a work order number. They remain visible with their `confidence_reason`, but rank under geometry-derived hours and over first principles. The skill also notes when the echoed standard comes from a superseded routing.

**Do actuals survive a drawing revision?**
That is decided per operation. Where the revision history shows a change to something the operation cuts or holds, older actuals become a cross-check rather than the basis. Unaffected operations retain them at rung 2, marked with the revision the job ran at.

**What happens when a record does not say whether it is in minutes or hours?**
It is set aside for that operation until the plant supplies the unit, and the dataset's `time_unit_flag` goes onto the internal sheet. Declared units are converted exactly and shown once, for instance 7.00 min/pc = 0.117 h/pc. Setup is stated in hours and run in minutes per piece.

**Can one total for a job be scaled to another quantity?**
No. Setup is incurred per job and run per piece, so 25 hours for 200 pieces does not become 0.125 h/pc at 50; the setup share is unknown. Quantity breaks use the highest rung with a split, and the lumped total appears beside it at its original quantity.